**I've taken enough online courses that left me with nothing but notes. Do I come out of AI Fluency for Scientists with anything usable in the lab?**

You build three things during AI Fluency for Scientists, the beta course on Claude Academy. The first is a workspace where Claude already knows your research, so you can stop explaining it. The second is an agent that finds the new papers in your field and sends you a report every week. The third is a benchmark made of five tasks, which shows whether a newly released model is better at your own work. Most lessons are hands-on exercises in Claude.